**Support reply: "Input tokens per turn rose after we moved to Claude Opus 4.5"**

Thanks for the details. You run multi-turn chats with thinking enabled on the Claude API, you pass the full history back on each turn, and you recently upgraded from an earlier Opus model to Claude Opus 4.5. The increase is consistent with a difference in default behavior.

Some growth is normal on any model. In a standard API conversation, every user message and assistant response is preserved completely and becomes input to each later turn, until the context window limit cuts off a turn's output.

What changed is the handling of thinking blocks, the thinking Claude generates during a turn's output. Opus models before Claude Opus 4.5 (and Sonnet models before Claude Sonnet 4.6) have previous turns' thinking blocks stripped by the API. You sent them back, the API dropped them automatically, and your code never had to remove them. That thinking was charged a single time, as output tokens at generation, and it left the window's capacity free for conversation content.

Claude Opus 4.5 and later Opus models keep those blocks by default, as do Claude Sonnet 4.6 and later Sonnet models. The output-token charge at generation still happens once. Afterward, the kept blocks ride along in later requests, where they take up context window space like any other input and are billed as input tokens.

If you want the previous behavior on Claude Opus 4.5, thinking block clearing overrides the default. It works in both directions, so it can also retain earlier thinking on a model that normally strips it.